**`CLAUDE_CODE_RETRY_WATCHDOG`**

`CLAUDE_CODE_RETRY_WATCHDOG=1` tells Claude Code to keep retrying transient capacity errors. It is meant for unattended TypeScript Agent SDK runs that must wait through longer outages. On Claude Code v2.1.199 or later, setting the variable has two more effects: the cap of `15` on `CLAUDE_CODE_MAX_RETRIES` (the maximum API retry count) no longer applies, and other transient errors default to `300` retries.

```typescript
import { query } from "@anthropic-ai/claude-agent-sdk";

const result = query({
  prompt: "Analyze this code",
  options: { env: { ...process.env, CLAUDE_CODE_RETRY_WATCHDOG: "1" } },
});
```